**Some pre-October Google Docs sessions have the Google label and others don't. Inconsistent?**

*All of them began in the summer of 2026.*

The start date isn't what decides it. In the Claude Enterprise Compliance API, a local session's `product_surface` field identifies the product from the session's most recent activity. The API started recording the Google add-in values (`office_agents/google_docs`, `office_agents/google_sheets`, `office_agents/google_slides`) on October 5, 2026.

A Google add-in session whose latest activity fell on or before that date can show bare `office_agents`, meaning that the app was not recorded. If the user works in the session again, it switches to the matching Google value. That fits what you see: reopened sessions gained the label, while untouched ones can keep the bare value.